**Inference hooks in Claude Enterprise**

Inference is the step in which a model processes a prompt and produces a response. An inference hook is a check placed ahead of that step, so that a prompt is examined before it reaches Claude. Anthropic offers inference hooks as a security feature for Claude Enterprise organizations, and it announced in the Claude changelog that the feature was out of beta for those organizations.

The mechanism involves two parties. Anthropic runs the hook, and the organization supplies the decision. Each governed prompt is sent to an AI security server, which is operated either by the organization itself or by its security vendor. The hook then waits for that server to return a verdict, which is either allow or deny, and inference does not start until the verdict arrives.

A deny verdict has two effects. The request never reaches the model, and the person who sent it is shown the reason that the security server gave.

The location of the hook determines its reach. It runs on Anthropic's servers rather than on users' machines. For that reason it applies across supported Claude products, and nothing has to be installed on anyone's device. The hook and the security server are separate components: the first is on Anthropic's side, and the second is run by the organization or the vendor that it uses.